Should the previous credential go back on disk or not? A volunteer running a food bank's inventory assistant in Claude Enterprise faces that question after his MCP tunnel's Docker Compose swap failed and he removed the second tunnel client.

It depends on timing. Restoring the old connect token, the credential that the tunnel client reads at startup, is needed if the cause can't be corrected immediately, because the still-serving old client reads the stored token on restart. He takes the old token from his secrets manager and, from the deployment directory in the same shell, reruns the **Store the new token** command with it:

```bash
(
  sudo -v && printf 'Connect token: ' && read -rs TOKEN; echo
  [ -n "$TOKEN" ] && printf %s "$TOKEN" |
    sudo install -m 0400 -o 65532 -g 65532 /dev/stdin data/connect-token &&
    sudo ls -l data/connect-token
)
```

The listing of `data/connect-token` should show the current time and a size above zero. If he can fix the cause now, he skips the restore.